Earnings season leaves Hana, a business reporter, with more company announcements than she can read before her deadline. She wants to get at what firms said about their results from inside the AI tool that she writes with.

Three tools in the Speeda connector, which is listed in Claude's marketplace, deal with earnings and disclosure content. `get_flash_earnings_report_content` is named for the content of flash earnings reports. `get_financial_results_briefing_long_summary` is named for long summaries of financial results briefings, and `get_integrated_report_long_summary` for long summaries of integrated reports. These fit with what the listing says about the connector as a whole: it gives access to primary disclosures such as securities reports and timely disclosures. Hana would add Speeda through the "Add to Claude" button on its page, claude.com/marketplace/plugins/speeda.